# Worked example: reading a key's identity from a disable response

An administrator calls the Claude API's beta Disable API Key endpoint and wants to confirm which key was touched. These fields are part of the `BetaAPIKey` object that the call returns:

```json
{
  "name": "Developer Key",
  "partial_key_hint": "sk-ant-api03-R2D...igAA",
  "principal": {
    "type": "user_actor",
    "user_id": "user_01WxYzAbCdEfGhJkMnPqRsTu"
  },
  "scope": {
    "type": "workspace",
    "workspace_id": "wrkspc_01AbCdEfGhJkLmNpQrStUvWx"
  }
}
```

**Which key is it?** The `partial_key_hint` shows the key with part of it redacted, here `sk-ant-api03-R2D...igAA`. Had the hint been `null`, which is allowed, the administrator would rely on other fields such as `name`.

**Whose identity does it use?** `principal` names the User or Service Account that the key acts as. The `type` of `"user_actor"` marks a User, and `user_id` says which one. An unbound key would show `"principal": null`.

**Where does it belong?** The `scope` places the key in the Workspace `wrkspc_01AbCdEfGhJkLmNpQrStUvWx`. A real ID appearing here doesn't rule out the organization's default Workspace, because that Workspace's real ID is reported too.

**What if the scope were different?** Suppose the response held `"scope": {"type": "organization"}`. The key would then have no Workspace. Only two kinds of key can be scoped that way: Admin API keys and principal-bound keys. Being bound to a principal doesn't force organization scope, as this example shows, since the key above acts as a User and still belongs to a Workspace.